Showing how a balance-sheet account moved from its opening figure to its closing figure calls for a schedule in which beginning balance plus activity less reversals equals ending balance. Anthropic's anthropics/financial-services repository on GitHub contains a skill that builds this kind of schedule and ties each of its components back to the general ledger (GL). That skill is named roll-forward, and it ships inside the month-end-closer agent plugin.